**`ant` CLI doesn't know about async tools**

*Beginner question. I use the `ant` CLI for Claude Managed Agents and can't find any way to set `async_tools`. Is the feature SDK-only?*

No, your CLI version is the likely cause. Older versions of the `ant` CLI don't have the `async_tools` field, and the same is true of older SDK versions. Install the latest version of whichever you use.

Check the side that runs your tools as well. If `EnvironmentWorker` or the session tool runner serves the session's tool calls, update it before you use async tools. Async tools let the agent keep working while calls run, and they change how calls must be answered. Once everything is current, create a new session with `async_tools` set to `{"type": "enabled"}`, since existing sessions can't gain it.